The Uber plugin for Claude accepts requests for estimates on a specific Uber product type. The example in its Claude marketplace listing is the phrase "Book an Uber Black", which names Black, one of the ride options that the plugin can show along with UberX, UberXL and Comfort. Naming a product in this way asks for an estimate for that product.